**Wallet and tag conditions: what shape do they take in upsertRule? (TRES Finance plugin, ERP rule skill)**

Both move from `conditions` in `rules.json`, the skill's draft rule file, into the `filters` object of the `upsertRule` input, but they are prepared differently. In the tres-erp-rule-suggestions skill, `conditions.wallets` becomes `filters.wallets`, and each wallet is enriched with `id`, `address` and `parentPlatform` taken from `erp.wallets`.

Tags are reformatted instead. `conditions.tags` becomes `filters.tags`, and every tag string is written as an object that repeats the tag in both fields:

```json
[{"id": "TAG", "name": "TAG"}]
```

A draft rule listing the tag `SWAP` would therefore send an object whose `id` and `name` are both `SWAP`.